In a bedtime-story app, children tap "What happens next?" to continue a tale. The following Claude API request has to include the part already written, and the C# developer has been gluing strings together to rebuild it.

The Anthropic C# SDK lets the earlier reply be converted block by block. Each content block in a response has a `Json` property. Wrap that in `new ContentBlockParam(...)`, collect the results with `ToList()`, and assign them to the `Content` of an `AssistantMessageParam`, the entry type for an assistant turn. `Select` and `ToList` come from LINQ, so add `using System.Linq`.

```csharp
using System.Collections.Generic;
using System.Linq;
using Anthropic;
using Anthropic.Models.Messages;

AnthropicClient client = new();

List<MessageParam> messages = [new UserMessageParam { Content = "Start a story about a sleepy fox." }];
var first = await client.Messages.Create(new MessageCreateParams
{
    Model = "claude-opus-5-6", MaxTokens = 1024, Messages = messages,
});

messages.Add(new AssistantMessageParam { Content = first.Content.Select(b => new ContentBlockParam(b.Json)).ToList() });
messages.Add(new UserMessageParam { Content = "What happens next?" });
```